**Will the SDK shrink a big capture?**

A theater's lighting designer runs cue software across a wide multi-monitor desktop and wants Claude, with a model such as `claude-opus-5-6`, to adjust cues there. The developer's driver captures the desktop at full size, on the assumption that something downstream scales it.

Nothing in the SDK does. With the computer toolset, in beta in Anthropic's Python and TypeScript SDKs, the `screenshot` and `zoom` tools return a `BetaScreenshotResult`, which Claude reads as one image block. The SDK doesn't resize those images, and the Claude API rejects any image that is over the model's limits.

Sizing therefore falls to the driver, the developer's code that operates the desktop. Both `screenshot` and `zoom` need to return images that already fit the limits of the model in use.